**Q: Am I right that I won't be re-interviewed every time I start a session with the ip-legal plugin?**

Yes. The cold-start-interview skill in the ip-legal plugin of Anthropic's claude-for-legal repository is not meant to run on every session. It tells Claude: "Don't run this interview on every session. Check the plugin config first. If it's populated, you're done."

The plugin config is the practice profile that the interview writes about your IP practice, stored here:

```
~/.claude/plugins/config/claude-for-legal/ip-legal/CLAUDE.md
```

Claude's first step is to check that file. When it is already populated, Claude is told to stop there and not start the interview again.